How far can effort be reduced on Claude Opus 4.8 when an application depends on the model's intelligence? Effort, the parameter that weighs Claude's intelligence against token spend, has cheaper levels, but most intelligence-sensitive use cases should not drop into them. The lowest recommended point for most of that work is the level where token usage and intelligence are balanced, which is `high`.